Which tool does Claude want, with what arguments, and how is this particular call identified? For a Claude API request that sends a `tools` array alongside the user message, the response answers all three whenever Claude determines that a call is needed. Take a user asking to book a meeting: the name would be `create_calendar_event`, the structured `input` would include `title`, `start` and `end`, and a unique `id` would label the call. These values arrive in a `tool_use` content block, and the response's `stop_reason` is `"tool_use"`.